**If the person who set up our Claude service account key gets removed from the organization, does production break?**

Production keeps running. A service account key on Claude Platform continues to work after the user who created it is removed from the organization. The key acts as the service account, a non-human identity with an ID of the form `svac_...`.

What does stop the key is archiving the service account, so check what depends on an account before you archive it. The same rule gives you a deliberate way to cut off access: archive the service account and its keys stop working. You can manage service accounts through the Admin API, but those endpoints accept only an access token with the `org:admin` scope. An Admin API key won't be accepted there.